**Q: I was browsing plugins for Claude and saw one called BioRender. Am I right that it has something to do with scientific figures?**

Yes, that is what its listing says. BioRender appears as a plugin in the Claude Marketplace on claude.com, at https://claude.com/marketplace/plugins/biorender. The listing describes it in one line: "BioRender MCP server for creating and accessing scientific illustrations". That description names two uses, which are making scientific illustrations and getting access to them. It also states what kind of component the plugin offers, namely an MCP server from or for BioRender. The listing page carries an "Add to Claude" link, which opens in a new tab.